**`"drop_block"` on Claude Sonnet 5.5 and Claude Haiku 5.5**

`prefix_mismatch_behavior: "drop_block"`, enabled by the `thinking-binding-controls-2026-08-01` beta header, tells the Claude API to drop thinking blocks left in turns kept after a threshold compaction summary (threshold compaction is also in beta). Claude Sonnet 5.5 and Claude Haiku 5.5 attach a condition: the option works only when the request uses `thinking: {"type": "adaptive"}`. Under any other thinking setting on those two models, the application has to remove the blocks from its messages itself.